**Approvals for recurring jobs that expire**

A marketing team has Claude compile a campaign summary every morning with a connected tool. Their administrator wants the job to run without a daily approval click, but he also wants someone to confirm the permission again each week.

Claude Desktop v2.7032.0 (2026-09-22) added `mcpScheduledTaskApprovalLifetimeDays` for third-party (3P) deployments. It limits how many days a scheduled task in Cowork or the Code tab may reuse a lasting approval for an MCP (Model Context Protocol) tool before it asks again. For a weekly check, he sets:

```json
"mcpScheduledTaskApprovalLifetimeDays": 7
```

The lasting option is offered even while persistent tool approvals are turned off, so that switch doesn't hide it. An administrator who doesn't want the lasting option at all sets the value to `0`, which removes it.